With her phone list finished, the owner of a language tutoring agency realizes that some prospects are better reached in writing. She wants a pointer to the next step without wading through a long menu.

The `call-list` skill in Anthropic's Small Business plugin closes briefly. It gives one line on what got built, then the single most relevant next step with its trigger phrase. That is usually "write this outreach" (`outreach-composer`), for leads that need email instead of a call. Up to two others may follow: "fill my funnel" (`/grow-pipeline`) or "update the CRM" (`crm-autopilot`). The maximum is three offers, and anything the owner declined earlier in the session is skipped. If she turned down a CRM update earlier, it is not offered again at the close.